System Bash 3.2 is the shell that the `bash` tool of a self-hosted Claude Managed Agents (beta) worker uses on macOS, since that is what sits at `/bin/bash` there. macOS also keeps its root volume read-only, so `mkdir` can't create `/workspace`. Give the worker a working directory that you can write to, for example a `workspace` directory in your home directory. With the `ant` CLI worker, that directory must exist before startup:

```bash
mkdir ~/workspace
ant beta:worker poll --workdir ~/workspace
```